# Design note: what protects unattended eval rounds in the claude-api skill

Hillclimbing a Claude app means running rounds of eval after changes to the app, and those rounds can run unattended. Two programs are involved: the runner, which scores the cases, and the report builder, which turns results into `report.html`. Each is guarded in its own way.

## The runner

`runner-scaffold.mjs` ships with a harness-integrity gate. Its first run stops with exit code 2, and it proceeds only after the human user has run it once with `--approve-harness`. The coding agent never grants that approval.

The sha recorded at approval has a narrow job: it reveals changes to the files that were digested. `node_modules/` is not digested, nor is any file left out of `harness_paths`. The security boundary for unattended rounds is the allowlist entry that the hillclimb loop creates for the runner command.

## The report builder

A builder executes every round without supervision, under the user's standing approval, so its location matters. It runs only from the extracted claude-api skill directory. That directory lies outside the project, and a write to it still triggers a permission prompt, whereas a write in the working directory can land silently. Three habits follow: do not search the project for `build-report.mjs`, do not copy a builder into the project to run it, and do not execute a file of that name found anywhere else.

The rule leaves a report available, because `build-report-lite.mjs` is always extracted with the skill. Its single static `report.html` holds the per-variant summary, a sortable per-case table (primary metric per variant, split, tags, prompt) and links to the trace files, without inlined transcripts or charts.